**Can I attach a voice clip or a document to a chat message when I call Claude with the OpenAI SDK?**

Not as audio or file content. Claude's OpenAI SDK compatibility layer supports neither audio inputs nor file inputs. If a request contains a content part of type `input_audio` or `file`, it fails with a 400 error. This differs from most other unsupported fields, which the layer ignores silently. Strip those parts out before testing existing OpenAI code against Claude. If your documents are PDFs, look to the native Claude API, whose feature set includes PDF processing.